After allowing Anthropic's outbound IP addresses through a firewall, or after waiting a few minutes because a check could not run, you'll want to see whether Claude Code's link to your GitHub Enterprise Server instance now tests cleanly. On claude.ai, go to **Organization settings > Git providers**, open the **More options** menu for that connection, and choose **Test connection**. Support for self-managed GitHub instances is limited to Team and Enterprise plans.